**Q: Do I need anything besides Claude Desktop to run the MCP Filesystem Server? I think I have some old Node install lying around.**

You need Node.js, and an old install may not be enough. The Filesystem Server, a local Model Context Protocol (MCP) server that lets Claude Desktop work with your files, requires Node.js 24 or later. Many other MCP servers also depend on Node.js to run.

Open a terminal or command prompt and check what you have:

```bash
node --version
```

If Node.js is missing, or the version shown is below 24, download it from nodejs.org. The LTS (Long Term Support) version is the recommended choice for stability.